**Q: Suppose the refusal fallback middleware retries at fast speed and hits a 429 or 529. Does it give up?**

A: That depends on how the entry is written. In client-side fallback with the Claude SDK, an entry that leaves `speed` out retries a refused fast mode request at `"fast"`. When that retry comes back with a 429 or a 529 error, the middleware sends it one more time with `speed` removed.

An entry that spells out `"fast"` doesn't get that resend without `speed`, because it stays fast only. Also note which errors trigger the extra try: a fallback model without fast mode returns a 400 on the fast retry, which isn't one of them. For such models, set the entry's `speed` to `null`.